**`lti_platform_id` and `lti_platform_issuer` (Compliance API)**

These fields describe the LTI platform on two activities from GET `/v1/compliance/activities`: `lti_platform_created` and `lti_platform_updated`, which record Anthropic staff creating or updating an LTI platform integration for an organization. `lti_platform_id` is the platform's UUID and is a required string on both. `lti_platform_issuer` is the platform issuer URL. It is a required string on `lti_platform_created`, but on `lti_platform_updated` it is optional and can be null.